# Test plan for an agent loop that uses Claude async tools

These tests cover a hand-written loop on the Claude Messages API that uses async tools with `claude-opus-5-6`. In this feature, available on Claude Opus 4.8 and newer models, a custom tool call can receive a running result (a `tool_result` with `status: "running"`) and afterwards one or more late results. The wait tool, `{ "type": "wait_20261101", "name": "wait" }`, is what Claude calls when it can only wait for one of them.

| Test | Arrange | Assert |
| --- | --- | --- |
| Entry outlives the work | History with one async call that has ended; no jobs running | `tools` still has the wait tool entry |
| Entry stays lean | Build `tools` with shared defaults on | The entry has no `strict`, `defer_loading`, `allowed_callers` or `eager_input_streaming` |
| Idle wait | Stub a response that calls `wait` while nothing runs | The loop produces a result for that call |
| Crashed job | Make the job raise an error | The late result has `status: "failed"` and no `is_error` |

The first test exists because the requirement follows the contents of `messages`. A running or late result anywhere in the history means that the request needs the entry, no matter how long ago the last call ended.

The second guards against a 400 error. Among the general optional tool properties, only `cache_control` is accepted on the wait tool.

The third reflects who answers `wait`: the application does, and a declared wait tool can be called in any response, including one where no call is running.

In the fourth, `failed` means that the call ended with an error, the same meaning as `is_error: true`. A block can't carry both fields, even with `is_error: false`, and the `content` of a `failed` result must be text that isn't empty.